Get Review Notice is the endpoint in Anthropic's beta Compliance API that reads one review notice. The request uses the GET method, and the notice is identified by the `notice_id` placed at the end of the path:

```
GET /v1/compliance/review/notices/{notice_id}
```

It sits alongside List Review Notices (`GET /v1/compliance/review/notices`), which lists Anthropic's notices to the organizations that the API key can reach.